A developer on a game studio's tools team wants to archive a playtest-analysis session by hand. She copies a cURL sample, sees that its address begins with `https://api.anthropic.com`, and is about to paste it into a terminal unchanged.

The studio runs self-hosted Claude Managed Agents, so the request has to go to the studio's own server. If she runs the sample as written, she sends her credential to Anthropic.

After pointing her client at her server, she should edit every cURL sample before running it. The text to find is:

```
https://api.anthropic.com
```

The replacement is:

```
$ANTHROPIC_BASE_URL
```

The same substitution applies to each cURL sample that she uses against the self-hosted server, including the one for deleting the session after it is archived.